**Shapes of the `diagnostics` response field?**

There are three. Cache diagnostics, the Claude API feature that compares consecutive requests to explain prompt cache misses, sets `diagnostics` on the response `Message` to one of these values:

- `null`: the request didn't opt in, had no earlier message to compare, or didn't diverge before the last cache breakpoint.
- `{"cache_miss_reason": null}`: the comparison hadn't finished, so the result is inconclusive.
- `{"cache_miss_reason": {...}}`: a reason is attached, and its `type` identifies it.

A handler therefore needs three branches. In the Python SDK, where `response` is the returned message:

```python
d = response.diagnostics
if d is None:
    print("Nothing reported")
elif d.cache_miss_reason is None:
    print("Pending")
else:
    print(d.cache_miss_reason.type)
```